A classroom robotics tool runs on short-lived cloud functions. After Claude asks to read a file, a second function sends a new request containing only the file's text.

With the text editor tool, the application does read the file itself, but the reply needs more structure. The contents go in a `user` message as a `tool_result` block whose `tool_use_id` equals the `id` of Claude's `tool_use` block. The request also repeats `tools`, the original prompt and Claude's assistant turn. In the Python SDK:

```python
response = client.messages.create(
    model="claude-opus-5-6",
    max_tokens=1024,
    tools=[{"type": "text_editor_20250728", "name": "str_replace_based_edit_tool"}],
    messages=[
        {"role": "user", "content": "Can you fix the syntax error in primes.py?"},
        {"role": "assistant", "content": [
            {"type": "tool_use", "id": "toolu_01AbCdEfGhIjKlMnOpQrStU",
             "name": "str_replace_based_edit_tool",
             "input": {"command": "view", "path": "primes.py"}},
        ]},
        {"role": "user", "content": [
            {"type": "tool_result", "tool_use_id": "toolu_01AbCdEfGhIjKlMnOpQrStU",
             "content": file_contents},
        ]},
    ],
)
```

The functions must therefore keep those earlier messages between calls.